A developer debugging her team's self-hosted Claude sandboxes confirms receipt of a job by hand and inspects the response. The credential field is empty, and she suspects a broken setup.

An empty value there is normal. In the Claude API (beta), a work item in a self-hosted environment is a `BetaSelfHostedWork` object, and its `secret` field, typed as string or null, is the credential payload that the environment worker uses to execute that item. It may be populated when polling for work, and it is null on all other retrieval paths. Acknowledge Work, the call she made, confirms receipt and is not the poll, so she should not look for the credential there. Even a polling response only may contain it. The pre-built worker in the SDKs and CLI calls these endpoints automatically.